A film-subtitling shop has a script that produces long translation style guides, waiting for each complete reply in a single call. Its output limit is 8,000 tokens, chosen when the model did no reasoning. For Claude Sonnet 5.6 the developer adds the roughly 16,000 tokens recommended for document work at `low` effort and arrives at 24,000.

That figure crosses a threshold. When `max_tokens` is greater than 21,333, the SDK requires the response to be streamed, so this Messages API call can't stay as a single wait for the whole reply and must be converted to streaming.

The extra room is needed because thinking can't be disabled on Claude Sonnet 5.6 and uses output tokens. Whether streaming is required depends on the final limit. The shop's shorter glossary job, which goes from 4,096 to 20,000, stays below 21,333 and doesn't trigger the requirement.